Subdomains, technologies, leading folders and popular pages each have a tool named after them in one Claude marketplace plugin. The matching names, in that order, are get-website-content-subdomains-agg, get-website-content-technologies-agg, get-pages-leading-folders-agg and get-pages-popular-pages-agg. These site content and page tools come with Similarweb, the plugin whose listing describes it as offering real-time web, mobile app and market data.